A bakery owner orders flour and butter every week and wonders how to tell whether each supplier bill is right without reading every line. The ap-processor skill in Anthropic's small-business plugin, found in the GitHub repository anthropics/knowledge-work-plugins, checks vendor bills with a three-way match.

Each of the three documents answers a different question. The purchase order shows what was ordered and at what price. The receiving ticket or packing slip shows what actually arrived. The vendor bill shows what is being charged.

When all three agree within tolerance, meaning within the allowed margin of difference, the match is clean. The skill says such a bill "needs no attention beyond a glance." If the baker's flour order, delivery slip and bill line up, she can glance at that bill and move to the next one.